**Being asked to approve the same command twice**

A second approval prompt for a shell command you already allowed can follow a Claude Code restart. When Claude Code can't confirm that the shell is back where the approval was given, it leaves the command unrun and tells Claude to `cd` to the intended directory and repeat the call, provided the command still makes sense. The repeated call may require fresh approval. Let Claude keep working and respond to the prompt if it appears. The result that starts this sequence begins `This call was not run.`